**Browser automation in Claude Code**

*Need Claude to drive a browser for testing. Which server?*

Use playwright-mcp. This Model Context Protocol (MCP) server gives Claude browser automation capabilities for testing and troubleshooting. MCP servers are how Claude Code reaches tools beyond Claude's built-in capabilities, and Claude Code already includes the MCP client that connects to them. Register the server with its name and start command:

```bash
claude mcp add [server-name] [command-to-start-server]
```

Claude Code then connects to it automatically on startup. If your goal is scraping web pages and not testing or troubleshooting, a different server covers that: firecrawl-mcp-server adds web scraping capabilities.